A plant-care chat app on Claude Haiku 5.5 has a firm product limit on how many user photos go into one request. Once the limit is reached, each new photo pushes out the oldest, so the history changes every time a photo arrives and the model's reasoning is discarded each time.

Claude Haiku 5.5 has preserved thinking, which checks `thinking` blocks against the earlier messages as sent to the Claude API. If a client-side cap on user-turn images is unavoidable, two things limit the damage. What gets stripped should be a deterministic function of the append-only history. And stripping should go down to the cap minus a headroom: with an example cap of 20 and headroom of 5, the app cuts back to 15, so crossings come once every several images instead of on every request.

Each crossing is still an edit, and it costs the reasoning after it.